Two getting-started resources, Start building with Claude and the Quickstart, cover a developer's first moves on Claude Platform. Start building with Claude, at platform.claude.com/docs/en/home, lays out three steps: choose a model, pick how you build, and install an SDK. The Quickstart, at platform.claude.com/docs/en/get-started, then teaches how to make a first Claude API call in minutes.